**Q: IT says they fixed the Entra email problem that was breaking my Claude Code login. Is there anything I have to do on my end?**

Yes, authenticate again. After an email mismatch between single sign-on (SSO) and SCIM provisioning in Microsoft Entra ID has been corrected, re-run the login in the Claude Code CLI:

```
claude auth login --sso
```

For a Console organization, use this form instead:

```
claude auth login --console --sso
```

Then confirm that the email matches your provisioned seat, since Claude pairs SSO logins with seats by an exact email match. The mismatch affects Enterprise plans and Console organizations that use SCIM provisioning.